Omar pasted two snippets from his notes into one command for testing his Model Context Protocol (MCP) server, and it stopped at once with this message:

```
Specify at most one of --web, --cli, or --tui.
```

The message comes from `mcp-inspector`, the binary that `npx @modelcontextprotocol/inspector` runs for the MCP Inspector. That binary is a thin launcher, and it owns only two things. One is the mode flag, which chooses the client: `--web` (the default), `--cli` or `--tui`. The other is `-h` / `--help`. At most one mode flag is allowed, and Omar's command began with both `--cli` and `--tui`.

He wanted the interactive terminal UI, so he removes `--cli`:

```bash
npx @modelcontextprotocol/inspector --tui node path/to/server/index.js
```

Leaving out the mode flag altogether would have started the Web client in his browser.